"Deprecated" and "Removed" are standing headings in the `changelog.mdx` of the Model Context Protocol (MCP) specification, sitting alongside the Major, Minor, and Other headings. A feature's deprecation is recorded under "Deprecated" in the changelog of the revision in which it takes effect, and a later removal is recorded under "Removed".